**When a claude.ai save gets served although uploads are held**

A team publishing plugins for a Claude Enterprise organization may notice that its own uploads wait for promotion while a version an administrator saved in claude.ai ends up served to members. The two sources of versions are treated differently. Builds you upload through the Plugins API are stopped from being served every time, whereas administrator saves in claude.ai are not stopped in every case. The mechanism behind this behavior is the plugin's pin, which is set with `served_version_id`.